Optional tool definition properties in the Claude API can be used together on one tool, apart from two pairings. First, `defer_loading: true`, which keeps a tool out of the initial system prompt until tool search surfaces it, cannot appear on the same tool as `cache_control`, the prompt-cache breakpoint. Second, `strict: true` on a user-defined tool cannot be paired with a code execution caller, such as `"code_execution_20260120"`, in that tool's `allowed_callers` array. Other combinations are allowed, provided the tool in question supports each property individually.